Mei added an `export` line to her shell profile so that Claude Code's background work would go through the company's network-control script. She wonders whether that is enough for the sessions that keep running after she closes the terminal.

It isn't. Claude Code's background service is detached: it starts on demand, outlives the shell and never re-reads shell profiles. `CLAUDE_CODE_PROCESS_WRAPPER` (Claude Code v2.1.208 or later, ignored on Windows), which names the corporate launcher, belongs in the `env` block of a settings file so that the service inherits it:

```json
{
  "env": {
    "CLAUDE_CODE_PROCESS_WRAPPER": "/opt/corp/launcher"
  }
}
```

For her one machine, Mei adds the block to `~/.claude/settings.json`. To deploy it to every machine in the organization, an administrator puts the same block in managed settings. A running service and open sessions read the variable once at startup, so they need a restart.